# Versions and availability behind `claude plugin eval`

Whether a Claude Code plugin eval suite runs depends partly on three things outside the suite: the Claude Code build, the git version and a switch that Anthropic controls.

The build comes first. Plugin evals require Claude Code v2.1.269 or later. A build from before the command became generally available answers with "plugin eval is currently in early access". Running `claude update` and repeating the command in a fresh session resolves it.

The server-side switch produces a different message, "plugin eval is currently unavailable". Here Anthropic has disabled the command, and nothing local turns it back on. The available step is to run `claude update` and try again later in a fresh session.

Git matters because a repository's configuration can launch programs such as hooks and credential helpers. For each run, Claude Code switches these off with environment configuration that git reads only from version 2.31. When the `git` on `PATH` is older, the suite stops before any case and exits 1 rather than score runs in which those programs could execute:

```text
git 2.30 is too old for claude plugin eval: it ignores the environment configuration (GIT_CONFIG_COUNT, added in git 2.31) that switches off the repository's git hooks and helper programs for the run. Install git 2.31 or newer.
```

Installing git 2.31 or later clears the error. The requirement applies only where git is installed.

The git check itself depends on the Claude Code version. Before v2.1.283, `claude plugin eval` didn't look at the git version, and on a git older than 2.31 the suite went ahead with the hooks, credential helpers and similar programs still on.